**Runbook: removing a replaced beta MCP tunnel that Argo CD deploys**

Scope: a Claude Enterprise MCP tunnel with the banner "This is a beta tunnel", installed as `mcp-tunnel` and synced by Argo CD. Its replacement, `mcp-tunnel-3`, is serving members, and the old connectors are already removed. Repeat steps 1 to 4 and step 6 for every install of the old tunnel, under that install's name.

1. Turn off automated sync in Argo CD before touching the deployment.

2. Scale the old deployment to zero and wait for its gateway pods to go away:

```bash
kubectl -n mcp-tunnel scale deployment/mcp-tunnel --replicas=0
kubectl -n mcp-tunnel wait --for=delete pod --timeout=330s \
  -l app.kubernetes.io/instance=mcp-tunnel,app.kubernetes.io/component=gateway
```

A plain Helm install would append `&& helm uninstall mcp-tunnel -n mcp-tunnel` to the wait. Argo CD and `kubectl apply` installs omit both the uninstall and the `&&`.

3. If the wait times out, look for a stuck pod with `kubectl -n mcp-tunnel get pods`, and only then run the commands again.

4. With the pods gone, delete this install's Argo CD Application. The equivalent for `kubectl apply` is deleting from the cluster the resources in the install's manifests.

5. Ask the Owner to open the tunnel that has the old domain and choose **Archive** from its three-dot menu. This can't be undone. No revocation comes first, since this kind of tunnel has neither connect tokens nor setup tokens.

6. Delete the old install's Secret, by default `mcp-tunnel` in the `mcp-tunnel` namespace. Read the command before running it and confirm that `mcp-tunnel-3` appears nowhere in it.